**Q: Task budgets work with Claude Opus 5.6 on the Claude API, so I figure they'll work with it on Microsoft Foundry hosted on Azure too. Correct?**

No. Claude Opus 5.6 is not listed for task budgets on Microsoft Foundry (hosted on Azure). That option supports the feature, an advisory token budget for an agentic loop that is in beta through the Messages API, on just six models: Claude Opus 5.5, Claude Opus 5, Claude Opus 4.8, Claude Sonnet 5.6, Claude Sonnet 5.5 and Claude Haiku 5.5. Claude Opus 4.7 is missing too, along with every Fable and Mythos model. The hosting option matters here: Microsoft Foundry (hosted on Anthropic) does list Claude Opus 5.6 for task budgets.